A research tool built by Andrei hands work to several helper agents, and all of their replies land in one stream. He wants a separate panel for each helper and one for the main conversation.

In the TypeScript Agent SDK those helpers are subagents, and the `agent_id` field on `SDKAssistantMessage` identifies the subagent that produced a message. It is absent on main-thread messages.

```typescript
if (message.type === "assistant") {
  const panel = message.agent_id ?? "main";
  console.log(panel, message.message.content);
}
```

The value equals the `task_id` on that subagent's `task_started` event and its other task events. It is unchanged when the subagent is resumed, so a resumed helper keeps its panel. When one subagent spawns another, messages from the nested subagent name the nested one, not its spawner. The field requires Agent SDK v0.3.292 or later.